Identifying which membership to remove in the Claude API takes two values: which workspace, and which service account. Both are strings placed in the URL. The workspace's ID follows `/v1/organizations/workspaces/`, and the service account's ID follows `/service_accounts/`, giving `/v1/organizations/workspaces/{workspace_id}/service_accounts/{service_account_id}`. These are the `workspace_id` and `service_account_id` path parameters of Delete Service Account Workspace Member, the beta organization endpoint invoked with the `DELETE` method.